Hana is designing a database table for her research agent's conversation history and needs to decide what identifies each stored transcript. She was about to invent her own ID scheme.

The Claude Agent SDK already supplies one. A `SessionStore`, the adapter that mirrors transcripts to your own backend, receives a `SessionKey` in `append` and `load`, and that key addresses exactly one transcript. In TypeScript it looks like this:

```typescript
type SessionKey = {
  projectKey: string;
  sessionId: string;
  subpath?: string;
};
```

`projectKey` (`project_key` in Python) is a stable, filesystem-safe encoding of the working directory. `sessionId` (`session_id` in Python) is the session UUID. The optional `subpath` appears when the entry belongs to a subagent transcript or a sidecar file instead of the main conversation. One session can therefore have several transcripts, told apart by `subpath`, so Hana's table has to account for all three fields.